Camera and microphone permissions are planned before the Zoom Meeting SDK is initialized on iOS, according to the ordering in the Zoom plugin's iOS lifecycle workflow guide (anthropics/knowledge-work-plugins). Preparation of the share path may be done at the same stage, though it is optional. SDK initialization and its auth callbacks follow as step two. The guide's name for the opening stage is "App launch and permission strategy."